Enable API Key, the Claude API's beta organization endpoint for turning a disabled key back on (`POST /v1/organizations/api_keys/{api_key_id}/enable`), has an example response in which `key_type` is `"user"`. In the same example, `created_by` has type `user`, `principal` has type `user_actor` with a `user_id`, and `scope` has type `workspace` with a `workspace_id`. These four fields of the example look like this:

```json
{
  "created_by": {
    "id": "user_01WxYzAbCdEfGhJkMnPqRsTu",
    "type": "user"
  },
  "key_type": "user",
  "principal": {
    "type": "user_actor",
    "user_id": "user_01WxYzAbCdEfGhJkMnPqRsTu"
  },
  "scope": {
    "type": "workspace",
    "workspace_id": "wrkspc_01AbCdEfGhJkLmNpQrStUvWx"
  }
}
```